**Q: I launch Claude Code with `--restricted`, and it can't send messages to my other sessions any more. Is that a bug?**

No, it is a deliberate change. Claude Code 2.1.359, released January 5, 2027, limited sessions started with `--restricted` to messaging only their own subagents and teammates. Other sessions fall outside that circle. Cloud sessions were named as the exception to this limit. If you want a `--restricted` session to reach further than its own subagents and teammates, name the SendMessage tool in the `--tools` flag when you start it. Listing SendMessage there is how you allow more messaging than the restricted default.